`{ from: <source> }` is a value form for `inference.headers`, the map of request headers that a self-hosted Claude Managed Agents server adds to model calls. It identifies the call or its session so that you can meter usage by agent or person. The sources include `request_id` (the ID of the model call), `session_id`, `agent_id`, `environment_id`, `creator_subject`, and `creator_issuer`. On a subagent's calls, `agent_id` still gives the ID of the session's agent. These two entries use example header names:

```yaml
x-agent: { from: agent_id }
x-session: { from: session_id }
```